**Q: Compaction is already off, and I tried to switch it back on with `DISABLE_COMPACT` in my Claude Code settings file. No luck. Shouldn't the variable work both ways?**

From a settings file it's one-way, and has been since Claude Code 2.1.311 on October 26, 2026. Compaction is how Claude Code replaces a long conversation with a summary, and `DISABLE_COMPACT` is the variable that disables it. The 2.1.311 release changed the variable in two places: settings files, and a mod's `$.env.set`. Set from either one, `DISABLE_COMPACT` can turn compaction off, but it can't re-enable compaction. That's why the value in your settings file left compaction disabled.